**Gate the command first, then cap what the shell may use**

Inside a sandboxed session for Claude's bash tool, two gaps remain: a command nobody intended to permit can still be executed, and a permitted one can consume a lot of CPU, memory or disk. The first gap is narrowed by checking each requested command, before it reaches the shell, against a list of what is allowed, which is an allowlist and not a blocklist. The second is narrowed by putting resource limits on the shell process, for instance with `ulimit`. Both measures supplement isolation on the application's side.